An intern has installed everything for a desktop agent demo and holds a new credential for the Claude API, but she cannot tell where the program expects to find it.

The computer-use-best-practices quickstart in Anthropic's anthropics/claude-quickstarts repository accepts the API key in either of two ways. She can put it in a `.env` file at the repo root, made by copying `.env.example` and then editing the copy. Alternatively, she can export it as the environment variable `ANTHROPIC_API_KEY`. The README shows both:

```bash
cp .env.example .env  # then edit .env
# or: export ANTHROPIC_API_KEY=...
```

One of the two is enough. If she chooses the file, the line it needs has the form `ANTHROPIC_API_KEY=<YOUR API KEY HERE>`.